An event-ticketing platform's customer plans a script that copies review summaries and notices out of its own Amazon S3 bucket, and asks whether Anthropic's role might write over a file that is already there. The review role in the Terraform setup file for Enterprise Frontier Safeguards (EFS) on Claude Platform can only create new objects under `review-summaries/*` and `review-notices/*`. The statement `ReviewCreatesSummariesAndNotices` allows `s3:PutObject` on those two prefixes with this condition:

```hcl
Condition = {
  StringEquals = {
    "s3:x-amz-server-side-encryption"                = "aws:kms"
    "s3:x-amz-server-side-encryption-aws-kms-key-id" = aws_kms_key.retention.arn
  }
  Null            = { "s3:if-none-match" = "false" }
  StringNotEquals = { "aws:SourceIdentity" = "anthropic-efs-review-removal" }
}
```

Three things must be on each write: `aws:kms` encryption, the ARN of the bucket's key, and an `If-None-Match` header, which makes S3 refuse a write onto a name that is taken.